Bytes are the unit for nearly every text length limit on a Claude Tag Bundle credential, including `password`, `username`, `key` and each entry in `path_prefixes`. A length check written for those fields should count bytes. One field in the Claude Tag API (beta, Claude Enterprise organizations only) is counted in characters instead, with a maximum of 255, and going over it produces a `400` that has no error code. That field is `display_name` (Java, PHP: `displayName`; C#, Go: `DisplayName`).